A server that still runs PHP 8.0 has to be upgraded before it can use Anthropic's library for the Claude API, because support begins at version 8.1.0. From that version upward, PHP code can call Claude by passing optional arguments by name and by describing structured inputs as value objects, with builder methods available as a second way to fill them in. The library that works this way is the Anthropic PHP SDK.